**The `managed_agents/mongodb_on_cma` package**

`managed_agents/mongodb_on_cma` is a package in Anthropic's claude-cookbooks GitHub repository. It is setup boilerplate for the cookbook titled "Fraud Review Agent with MongoDB Atlas and Claude Managed Agents". Claude Managed Agents is Anthropic's hosted runtime for stateful, tool-using agents. The package's scope is deliberately narrow: it holds only the pieces that the cookbook's notebook imports rather than reads. Its Python modules are `config.py`, `embeddings.py`, `tools.py`, `ap2_mandates.py` and `seed.py`, and it also carries a `self_hosted_sandbox/` directory with a Docker image.